**The Supabase Connector's Tools, Compared by What They Act On**

The Claude marketplace listing for the Supabase connector names the tools that it offers. A tool here is a named operation that the connector makes available to Claude. Sorting the names by the object that each one refers to shows how the set is organized.

| Object | Tools |
|---|---|
| Organizations | `list_organizations`, `get_organization` |
| Projects | `list_projects`, `get_project`, `create_project`, `pause_project`, `restore_project`, `get_project_url` |
| Cost | `get_cost`, `confirm_cost` |
| Branches | `create_branch`, `list_branches`, `delete_branch`, `merge_branch`, `reset_branch`, `rebase_branch` |
| Database | `list_tables`, `list_extensions`, `list_migrations`, `apply_migration`, `execute_sql` |
| Logs, issues and advisors | `query_logs`, `get_issues`, `get_advisors` |

Projects and branches have six tools each in this grouping, and both sets include a `create_` tool and a `list_` tool. Their remaining verbs differ. The project names use get, pause and restore, while the branch names use delete, merge, reset and rebase.

Among the five database tools, three begin with `list_` and cover tables, extensions and migrations. The other two are `apply_migration` and `execute_sql`. Migrations thus appear twice, once for listing and once for applying.

The smallest groups are pairs. Organizations have one `list_` tool and one `get_` tool, and cost has `get_cost` alongside `confirm_cost`. A final trio, `query_logs`, `get_issues` and `get_advisors`, is named for logs, issues and advisors.